A platform engineer shows agent search results in pages and wants a footer such as "showing 20 of 340." He also worries that slow searches on a huge monorepo look complete when they aren't.

The `Grep` tool of the Claude Agent SDK for Python, which runs regular-expression searches, has optional output keys for both concerns. Two give totals taken before the paging inputs `head_limit` and `offset` apply: `totalFiles` in `files_with_matches` mode, which requires Claude Code v2.1.208 or later, and `totalLines` in content mode, which requires v2.1.210 or later. `timedOut`, which requires v2.1.317 or later, is True when the search stopped early, so results may be incomplete.

```python
def footer(output: dict) -> str:
    key = "totalLines" if output.get("mode") == "content" else "totalFiles"
    text = f"total: {output.get(key, 'unknown')}"
    if output.get("timedOut"):
        text += " (may be incomplete)"
    return text
```